**One spelling in the config file, another in code**

Kwame is moving his team's remote tool settings out of a JSON file and into application code. The entry in `.mcp.json` reads `"type": "streamable-http"` and has worked fine, so he is about to paste it unchanged.

He should change that value. In `.mcp.json` and other JSON config files, `"streamable-http"` is accepted as an alias for the MCP (Model Context Protocol) server type `"http"`. Both mean the streamable HTTP transport. The Claude Agent SDKs' `McpHttpServerConfig` type, however, declares only `"http"`, so servers passed in code should use `"http"`. In TypeScript:

```typescript
const options = {
  mcpServers: {
    "claude-code-docs": {
      type: "http",
      url: "https://code.claude.com/docs/mcp"
    }
  },
  allowedTools: ["mcp__claude-code-docs__*"]
};
```

Any entries that Kwame leaves in JSON config files can keep either spelling.